**Q: Do I need a way for people to report security bugs in my listed plugin?**

Yes. The Anthropic Software Directory Terms, which cover plugins, MCP servers, Skill folders, apps, and other software submitted to Anthropic's directories, require you to implement and maintain a mechanism for receiving reports of security vulnerabilities. It has to accept reports from Anthropic and from third parties, so a channel open only to Anthropic would fall short. Receiving reports is half of the duty: you also agree to investigate them with a reasonable standard of care. Because the mechanism must be maintained, it needs to keep working after your plugin is listed.